Requests flow in while the connection was dialed out: that pairing is normal for MCP tunnels on Claude Platform, which are in research preview. Anthropic sends MCP requests toward your network, and they arrive over a link that the cloudflared connector inside your network established earlier. Only that link, and who initiated it, is meant when the tunnel is described as "outbound-only". The label says nothing about the direction of the requests.